**`allValidatedExchanges` returns empty**

`allValidatedExchanges` supplies the live list of supported exchanges that the tres-wallets-upload skill, from the TRES Finance plugin for Claude Code, fetches through the TRES MCP:

```graphql
query GetAllValidatedExchanges {
  ledgerFilters {
    allValidatedExchanges {
      id
      displayName
    }
  }
}
```

If it returns empty, the skill tells Claude to fall back to informing the user and linking to https://help.tres.finance.